A warehouse-robotics firm is moving its diagnostics agent to Claude Platform on AWS. The agent's tools already run on the firm's own machines, and the migration checklist has two open lines: where to put the worker's environment key, and which memory store to attach to each session.

Both lines change on AWS. In Claude Managed Agents, a `self_hosted` environment means that tools execute on the developer's own worker instead of in Anthropic's cloud container. On Claude Platform on AWS, that worker authenticates with IAM, so no environment key is involved and the checklist item becomes an IAM task.

The second line has to be dropped: sessions there can't attach memory stores. If the diagnostics design depends on a memory store, the firm needs to rework that part before moving.